Imagine that the tunnel your install used by mistake has two installs of its own, one running and one stopped. In the cleanup after a Claude Enterprise MCP tunnel domain or ID correction, you print three certificate authority (CA) fingerprints: one for your corrected install and one for each of the other two. Being stopped doesn't exempt an install, and each one is addressed by its own install name. This is step 2 of the cleanup, **Compare the CA fingerprints**.